# Questions and answers on storage buckets in the Claude API beta reference

**How does an organization register a bucket that it owns?**
It calls Create External Storage, `POST /v1/organizations/external_storage`. The endpoint registers a bucket located in the organization's own cloud account, and the resulting resource is called External Storage.

**When is the bucket verified?**
Verification takes place when the storage is activated. At creation, the External Storage is saved as `pending_configuration`.

**Can the name be changed after registration?**
Yes. Update External Storage, `POST /v1/organizations/external_storage/{external_storage_id}`, either renames the storage or clears its name.

**Must the storage reach a particular status before it is renamed?**
No. The update endpoint works in any status, which includes `pending_configuration`.

**Which endpoint shows buckets used for Claude on Google Cloud's Agent Platform?**
That is a separate endpoint, Get Google-Managed Project Data Controls:

```
GET /v1/organizations/providers/google/projects/{project_number}/data_controls
```

It gets a Google Cloud project's storage buckets and encryption keys for Claude on Google Cloud's Agent Platform, and it includes the status of each region.

**How do the two kinds of path identify their target?**
A single External Storage is addressed by `{external_storage_id}` under `/v1/organizations/external_storage`. The data controls endpoint is addressed by the Google Cloud project's `{project_number}` under `/v1/organizations/providers/google/projects`.